A founder wants an event-ticketing app with live seat counts and checkout. She has seen AI tools stall after a dozen steps and doubts that one could finish something this long.

Anthropic's case study on Emergent, which names no Claude version, reports what changed after Emergent gave Claude full access to virtual machines. Projects could complete 100+ step workflows, compared with 10-15 steps previously. Emergent's agents built full-stack applications with separate frontend and backend architectures. They handled complex features like WebSockets (a way to keep a live connection between browser and server), real-time updates and payment processing. They also recovered from errors automatically by fixing their own mistakes. Real-time updates and payment processing are the two kinds of feature that the founder's app needs.